# Four degrees of recovery in organization webhooks

Failures in organization webhooks, the Claude API beta managed under `/v1/organizations/webhooks`, differ in how much can be regained afterward. Ranking them that way shows where caution matters.

**Recovered by repeating.** When someone else's request alters the organization's endpoints at the same moment as yours, yours returns a `409`. Send it again.

**Recovered by finding the cause.** A `404` has five possible origins. Three lie in the request: it lacks `anthropic-beta: webhooks-2026-10-07`, it uses a credential of an unaccepted kind, or its `webhook_endpoint_id` matches nothing in the organization. Two lie in the organization: Anthropic hasn't turned organization webhooks on, or HIPAA readiness is enabled. An organization with HIPAA readiness can't use the feature at all.

**Recovered with a gap.** If the default workspace uses a customer-managed encryption key, meaning a key you control in your key management service (KMS), endpoints with values encrypted by it need that key for delivery. A temporary loss of the key doesn't disable them, and deliveries pick up again when Anthropic can use it. The events that came due in between are dropped for good. You make up for them by catching up: confirm each endpoint's `state` is `enabled`, then inspect the underlying keys, buckets or user profiles yourself.

**Not recovered.** Deleting that key in your KMS turns the outage into a lasting condition. Deliveries to dependent endpoints never resume. The get, delete, list, create, update and replace-secret requests that failed during the outage keep failing. Building a replacement is closed off as well, because you can't create another endpoint.